`memory-seed/service-map.md` is a file in the "Ship Your First Managed Agent" workshop, part of Anthropic's GitHub repository anthropics/cwc-workshops. It holds sample data for the workshop's fictional e-commerce stack. A table covers four services (checkout, cart, inventory and auth) and gives each one's owning team, database and other dependencies. The checkout row, for instance, lists the payments team, `db-primary` and `stripe-api`. Notes after the table explain which services share a database: checkout and cart both use `db-primary`, while inventory has `db-inventory` to itself. The workshop is a sample that is not maintained and does not accept contributions.